A newsletter-drafting service puts refused jobs into a queue that a worker drains once an hour, resending each to a second Claude model. The developer would like those resends to avoid a second charge for caching the conversation.

Fallback credit does that, but the hourly queue is too slow: the retry has to go out within 5 minutes. In this beta Messages API feature, the refusal includes a token at `stop_details.fallback_credit_token`. Send the same request to a permitted fallback model and put the token in the `fallback_credit_token` parameter. Both calls need the beta header. A retry in the Python SDK looks like this, where `response` is the refusal and `messages` is unchanged:

```python
retry = client.beta.messages.create(
    model="claude-opus-4-8",
    max_tokens=1024,
    cache_control={"type": "ephemeral"},
    messages=messages,
    fallback_credit_token=response.stop_details.fallback_credit_token,
    betas=["fallback-credit-2026-07-01"],
)
```